Pruning bulky tool results from earlier turns can shrink a long Claude API agent loop, but a client-side edit of earlier turns invalidates later thinking on models that run the preserved-thinking check, and it breaks the prompt cache from that point. A plan from `/claude-api cost-optimize` that touches history, `system`, or `tools` must therefore be checked against the reference that decides which history edits are valid: Anthropic's Preserved thinking page.